# Worked example: the code Claude wrote to check travel budgets with PTC

A Claude Cookbook tutorial dated November 24, 2025 asked `claude-sonnet-4-6` which engineering team members exceeded their Q3 travel budget. It used programmatic tool calling (PTC), a Claude API capability enabled there through the beta messages API with `"advanced-tool-use-2025-11-20"`, in which Claude writes code that calls tools inside the code execution environment.

Claude's first response, with `stop_reason` `tool_use`, opened with a text block. Next came a server tool use block (ID starting `srvtoolu_`, caller `direct`) carrying a Python program, and last a `get_team_members` tool use block (ID starting `toolu_`) issued by the code execution environment. The program included this:

```python
async def main():
    team_members_json = await get_team_members({'department': 'engineering'})
    team_members = json.loads(team_members_json)

    expense_tasks = [
        get_expenses({'employee_id': member['id'], 'quarter': 'Q3'})
        for member in team_members
    ]
    expenses_results = await asyncio.gather(*expense_tasks)

    travel_spending = {}
    for i, member in enumerate(team_members):
        expenses = json.loads(expenses_results[i])
        travel_total = sum(
            expense['amount']
            for expense in expenses
            if expense['category'] == 'travel' and expense['status'] == 'approved'
        )
```

Three things happen here. First, the developer's tools appear as async Python functions. Each accepts one dict of inputs and gives back a JSON string, which the code decodes with `json.loads`.

Second, the expense lookups run in parallel. The list comprehension prepares one `get_expenses` call per team member, and `asyncio.gather` runs them together.

Third, the arithmetic stays in code. Only approved items in the travel category are added up, and that filtering takes place in the code execution environment. The mock API can return several hundred records per employee, each with receipt URLs, approval chains and merchant details, and those records were processed by the program rather than read through the model's context window.